Thursday at two, Lucía has forty-five minutes with a retail chain's technology team. Her last few meetings went pleasantly and ended with nothing decided, and she does not want that to happen again.

The `meeting-prep` skill, one of seven sales skills in the Humantic AI plugin for Claude, readies a seller for one particular sales meeting. It organizes the preparation around the single outcome that meeting has to produce. From there it covers who will be in the room, how each attendee takes in information, what has changed at the account, and the ask the seller will make. Lucía adds the plugin from the Claude marketplace and asks Claude to prepare her for Thursday's meeting with the retail chain. The skill draws on the plugin's connection to Humantic AI, which provides account research and people research.